**Q: What does the prompt for a hands-off bug-handling routine in Claude Code actually look like?**

The Claude Code team gave this example of a proactive loop, a loop triggered by an event or schedule with no human in real time, in its June 30, 2026 loops article:

```
/schedule every hour: check #project-feedback for bug reports. /goal: don't stop until every report found this run is triaged, actioned, and responded to. When fixing a bug, use a workflow to explore three solutions in parallel worktrees and have a judge adversarially review them.
```

The `/schedule` part (in research preview at that date) sets an hourly check of #project-feedback. The `/goal` part defines done: every report found in that run is triaged, actioned and responded to. The last sentence asks for a workflow that explores three solutions in parallel worktrees, with a judge reviewing them adversarially.